Four product managers contributed skills to a shared Claude Cowork plugin for launch planning. Six months on, one skill gives outdated advice, and each of the four assumed somebody else was looking after it.

The habit that prevents this is one owner. Every shared Claude Cowork plugin should have a named person with three responsibilities. That person reviews changes, runs the evals (checks against the cases the team cares about) after edits, and decides when to update or retire the plugin. This matters because teammates who receive a plugin through the organization's private marketplace can't edit it; updates flow from whoever maintains it. The product managers should pick one of themselves by name, and that person then decides whether the outdated skill calls for an update or the plugin should be retired.